Noor has Claude keep an eye on a long deployment log and remembers an option that let the watch run without any timeout. In Claude Code 2.1.271 that option, `persistent`, was replaced. Watches made with the Monitor tool now always have a deadline. The longest allowed is 30 minutes, and in single-prompt runs started with `-p` the limit is 10 minutes.

In place of an endless watch, Monitor notifies Claude to re-arm, which means setting up the watch again. For Noor's hour-long deployment, one watch cannot cover the whole period. She should expect it to end within 30 minutes in an interactive session, or within 10 in a scripted `-p` run, with Claude told to re-arm it.